If a value that you placed in `.env` never reaches your self-hosted Claude Managed Agents server on Docker Compose, there are two things to check. One is the command: a restart leaves `.env` unread, whereas `docker compose up -d` picks up the change. The other is whether the variable's name was added to `docker-compose.yml`, since the container gets only the variables named under the `cma-server` service's `environment:` list.